**Q: Is there one common field, like `content` or `text`, that holds the new text in every edit from Claude's text editor tool?**

There isn't. Each file-changing command of `str_replace_based_edit_tool` names its text differently, so check `command` first and then read the matching key:

- `create` puts the new file's content in `file_text`.
- `insert` puts the added text in `insert_text`.
- `str_replace` uses a pair: `old_str` for the text being replaced and `new_str` for what takes its place.

A small Python helper that pulls the incoming text from a tool call's `input` dictionary:

```python
NEW_TEXT_KEY = {
    "create": "file_text",
    "insert": "insert_text",
    "str_replace": "new_str",
}

def new_text(tool_input):
    return tool_input[NEW_TEXT_KEY[tool_input["command"]]]
```

The remaining command, `view`, only reads and carries no text to write.